Hoping for snappier answers, the developer of a 3D-printer troubleshooting bot swaps in a smaller Claude model. Some sessions feel quicker, others drag, and nobody can say why.

On the Claude API, a smaller model usually does have a shorter time to first token (TTFT, the wait before it starts responding) and a higher output speed. There are three ways it can hand that lead back. It may write several times as many tokens for the same diagnosis. It may need more calls to reach one. Or it may think before producing any output, so the user sees the first visible text later even though TTFT is shorter.

To find out whether the swap paid off, the developer runs both models on the eval and compares seconds per completed task, recording output tokens per task alongside.